**Audit horizon longer than 6 years**

*Hypothetically: if an audit horizon runs longer than six years, can the Claude Compliance API be the system of record for activity logs and local session transcripts?*

Not for the whole span. Anthropic retains Activity Feed records for 6 years, and local session transcripts (sessions on users' machines) default to 6 years too. Local transcripts can last less: a finite custom conversation retention period replaces the default, and organizations with HIPAA readiness enabled get 30 days.

When a legal-hold or audit horizon passes the 6-year mark, have your pipeline write each Activity Feed page and each local session transcript to your own archive at the time it ingests them. The archive then covers the years that the API doesn't.